**Q: Honestly I'm a bit lost on how my Ruby app talks to a running Claude Managed Agents session. Is there one place in the SDK for watching it, looking back at what happened, and saying something to it?**

A: Yes, `client.beta.sessions.events` covers all three jobs, and each method takes the session ID as its first argument.

- `stream_events` opens the live stream (server-sent events, or SSE), which carries events occurring after it opens.
- `list` returns past events, and `auto_paging_each` walks through the pages.
- `send_` posts events to the session, such as a user message or a tool confirmation.

```ruby
stream = client.beta.sessions.events.stream_events(session.id)

client.beta.sessions.events.list(session.id).auto_paging_each do |event|
  puts "#{event.type}: #{event.id}"
end

client.beta.sessions.events.send_(
  session.id,
  events: [{
    type: "user.message",
    content: [{type: "text", text: "Review the auth module"}]
  }]
)
```

Write `send_` with its underscore, which keeps it from shadowing `Kernel#send`.